A help-desk product uses the Claude API to sort tickets into billing, technical and account categories. The developer announces 88% accuracy, then a colleague notices that 85 of the 100 test tickets are billing questions.

Class balance, an item in Anthropic's eval health checklist, addresses this. For classification-style evals, where the output is a label, the developer should check the label distribution and report the majority-class baseline alongside model scores. That baseline is the score earned by always answering with the most common label.

Here, a sorter that says "billing" every time scores 85%. A report reading "model 88%, majority-class baseline 85%" shows a three-point margin that the lone 88% concealed. A short script that loads every case and counts labels provides the distribution across the full set.